A freelance developer, Henrik, looks after code for three clients: a bakery's ordering site, a gym's booking tool, and a charity's donation page. Each lives in a different repository, and each needs a change this week.

Claude Code on the web, since renamed cloud sessions, fits this arrangement because Claude Code runs in the cloud there. Anthropic's October 20, 2025 announcement said that users can run multiple tasks in parallel across different repositories from a single interface. Henrik can start all three jobs in one place without finishing one before beginning the next.

Two things help at the end of each job. The feature offers automatic PR creation, meaning that a pull request is opened for him, and it gives clear change summaries. Anthropic presents these as a way to ship faster.